Priya supervises an accounts payable team. A colleague has shown her a demo of an AI agent reviewing expense receipts, and she has one question: what does the agent do when a claim is neither plainly fine nor plainly wrong?

The demo is the Gate expense-approver example from the cookbooks for Claude Managed Agents, Anthropic's hosted runtime for stateful, tool-using agents. Its agent classifies each receipt against the policy in `policy.yaml`, and it has two custom tools for doing so. When the case is clear, the agent uses `decide()`, which covers approvals as well as rejections. Anything ambiguous goes to `escalate()`.

For Priya, this means that doubtful claims have a route of their own, separate from the clear verdicts. The example's twelve sample receipts include one with a deliberately ambiguous category, and the file that uses them is named `CMA_gate_human_in_the_loop.py`.